"Claude still can't see our wiki," reads the help desk ticket from an analyst named Tomasz. The technician on duty, Hana, isn't sure where to start looking in the company's Claude Enterprise setup.

Wiki access comes through a connector, which links Claude to another application, and connector access in Claude Enterprise is controlled at three separate gates. Hana can check them in order. The organization gate determines whether the wiki connector is available in the organization at all. The role gate determines whether the role of Tomasz's group includes it. The member gate determines whether Tomasz has connected his own account. An Owner or Primary Owner sets the first two, and by default the member handles the third. Claude can reach the wiki's data only when all three are open, so a single closed gate explains the symptom.